No sample code or prototype accompanies the Model Context Protocol (MCP) feature deprecation policy, since a process has nothing to implement. What it called for instead were specification edits covering the two features already informally deprecated (HTTP+SSE transport; `includeContext` set to `"thisServer"` or `"allServers"`). Those edits were scheduled to go straight into `draft/`, with no separate implementation gate, once the proposal became Final. The proposal in question is SEP-2596, Specification Feature Lifecycle and Deprecation Policy, created on 2026-04-17.